Can a bug-free eval still fail to answer "is prompt B better than prompt A?" for a Claude API application? Yes. Clearing all of the task, harness, metrics and grader checks shows that the eval is built correctly, but the difference between the prompts might be too small for the eval to pick out from noise. In that case its results cannot support the decision. The missing property is resolution: enough signal to detect the specific effect you are after.